**We generate an HTML report every round, so pasting a markdown table into chat seems redundant. Can we skip it? We're on the lite builder.**

Keep pasting it. The `/claude-api hillclimb` loop has two report builders for a Claude eval, full and lite, and the lite report shows only the primary metric. The guardrail, perf, `$/run` and `spend` columns don't appear in it. The markdown status table is what carries them, so with the lite report it goes under each round's one-line headline.

Skipping the table is appropriate only with the full viewer, whose Summary tab at `report.html#tab=summary` reproduces the whole table. On lite, dropping it would leave the round's update without any view of how latency or cost moved.